**Where the embeddings come from in the Text to SQL RAG example**

Finding the schema entries that fit a user's question requires embeddings, vector representations of text that can be compared for similarity. In the Python example from the Claude Cookbook's "Text to SQL with Claude" guide of September 23, 2024, these come from VoyageAI's `voyage-2` model, reached through a client that reads its key from `VOYAGE_API_KEY`. The two lines below belong to the class that the guide writes for Retrieval Augmented Generation (RAG) over a schema, named `VectorDB`.

```python
self.client = voyageai.Client(api_key=os.getenv("VOYAGE_API_KEY"))
self.query_cache[query] = self.client.embed([query], model="voyage-2").embeddings[0]
```